A pottery studio's glaze-chemistry helper gives each Claude model its own `system` prompt. Running `prefix_diff.py`, the preserved-thinking migration script that compares request pairs, flags several switches, and the developer wonders whether to trust every flag.

The script is sure of one case. It passes a round trip through a model that doesn't run the prefix check (the Claude API's test that the conversation before a `thinking` block is unchanged) when the return undoes the change to `system` or `tools`. It recognizes such a model by its Claude API ID.

Otherwise it doesn't know which models read each other's blocks. It flags the first switch, and it flags a return that replays new blocks from the other model, even where the API accepts them. Confirm those flags with the migration probe before treating them as prefix breaks.